**Handing a conversation from staging to production**

A team opens a server-held Claude conversation in a test workspace, then tries the next turn from a production workspace with another API key. The Messages API answers 404 with `thread_not_found`. A change of organization, user or service account has the same effect. One API key and one workspace should serve the whole conversation, and on Claude Platform on AWS one IAM role or user. The binding is a property of message threads (beta); to proceed under the new identity, send the full conversation in a new create request.